A database import at a music-licensing startup fails on a uniqueness rule. The table allows one row per developer per day, yet the Claude Code usage feed delivered two rows for the same email address and date. The engineer suspects duplicates and considers dropping the second row.

The rows aren't duplicates. In the Claude Code Analytics API, part of the Admin API, an actor (a user or an API key) can have several records for the same day, one for each combination of `terminal_type`, `customer_type`, `subscription_type` and `is_remote` values. A developer who worked in `vscode` in the morning and `tmux` in the afternoon appears under both terminal types. Remote and local sessions are likewise separated by `is_remote`.

Dropping a row would lose real activity. The import should store every record and add up an actor's records to get its daily totals.